# Multiagent orchestration in Claude Managed Agents

A Claude Managed Agents session runs one agent, but that agent does not have to do every part of a complex job alone. Multiagent orchestration lets it coordinate with other agents inside the same session. Those agents can run in parallel, and each one has its own isolated context. Working this way helps improve the quality of the output, and it can also shorten the time the job takes.

The session's agent has two ways to hand work off and one way to get guidance:

- **Subagents.** The agent delegates tasks itself and then reads the report that each subagent returns.
- **Dynamic workflows.** The agent writes a workflow, which is a program that runs many agents in the background and combines what they produce.
- **An advisor.** The agent keeps the work and consults an advisor model for guidance along the way.

Control is split between the developer and the agent. You decide which of the three approaches are open to the agent, and you can restrict it to agents that you list. The agent then determines the moments at which it uses them. You can steer that timing through the system prompt, by stating there when a workflow run, meaning one background execution of a workflow, is the right tool.

Multiagent orchestration is a beta feature, and its beta header is `managed-agents-2026-04-01`. The beta is offered on the Claude API, Amazon Bedrock, Claude Platform on AWS, and Claude Models on Google Cloud (Anthropic managed). Amazon Bedrock offers a narrower version: advisor models are not available there, and the agent's `multiagent` block takes only the `coordinator` type.